**Changing course in a long session without reprocessing it**

Long conversations on the Claude Messages API often need adjustments after many turns. Two of them travel as `role: "system"` messages added at the end of `messages`: a new instruction, and a new effort level.

The text case looks like this in the Python SDK, where `history` stands for the turns sent earlier:

```python
response = client.messages.create(
    model="claude-opus-5-6",
    max_tokens=1024,
    cache_control={"type": "ephemeral"},
    messages=history + [
        {"role": "user", "content": "Draft the next query."},
        {"role": "system", "content": "From now on, write all SQL as parameterized queries."},
    ],
)

for block in response.content:
    if block.type == "text":
        print(block.text)
```

The system entry closes the list behind a user turn, and the loop prints each text block of the reply.

The top-level `cache_control={"type": "ephemeral"}` argument selects automatic prompt caching. Every request stores the conversation up to that point, and the next one reads whatever prefix is unchanged. Because `history` remains byte-identical, the request with the SQL rule still reads it from cache. Dropping `cache_control` altogether, with no explicit breakpoint in its place, removes the benefit: nothing is cached and the whole conversation is charged at the regular input token price each time. Short sessions show no activity either way, since `cache_creation_input_tokens` and `cache_read_input_tokens` hold at 0 while the prompt is under the minimum cacheable length.

The effort case is called per-message effort and is in beta. A system message carries `output_config.effort` to change the level partway through the conversation. When its `content` is empty and effort is all it sets, it can follow a turn of any role, but it must be added after everything already sent.